# Troubleshooting: effort levels in Claude Code

**Symptom: a level is missing from the `/effort` picker.**
An organization effort limit, the maximum effort level that Claude Enterprise admins set per model for each custom role, hides every level above the cap. Because each model has its own cap, the list can change after you pick another model with `/model`. If you hold several roles that grant the model, you already have the most permissive cap among them.

**Symptom: you passed `--effort` with a higher level and saw no complaint.**
Claude Code lowers the request to the cap and continues. The same happens when you name the level with `/effort`. Where the warning appears depends on the kind of run:

| Run | Warning goes to |
| - | - |
| Plain-text `--print` started with `--effort` above the cap | stderr, with the requested and applied levels |
| Interactive session | debug log |
| `json` or `stream-json` output | debug log |
| Background agent | debug log |

**Symptom: `Your organization limits effort for <model>`.**
The limit comes from your organization. If you need the higher level, ask an organization admin to raise the limit, and restart Claude Code once that is done.

**Symptom: a request fails with `API Error: 400 Invalid effort level`.**
1. Update Claude Code to v2.1.314 or later.
2. Restart it.
3. If the error persists, check `CLAUDE_CODE_EXTRA_BODY` and delete any `output_config.effort` key it contains.